Microsoft Entra ID serves an OpenID Connect discovery document at each tenant's own issuer URL, which for v2.0 tokens is `https://login.microsoftonline.com/<TENANT_ID>/v2.0`. Two things follow when you connect Azure workloads to the Claude API through Workload Identity Federation. First, a company with workloads in three Entra tenants registers three separate federation issuers with Anthropic, one per tenant. Second, each of those issuers sets `jwks` to `{ "type": "discovery" }`, the setting known as discovery mode.